**An exam, a budget task and a donor report as evidence**

Scores rose 12 points after a professor redesigned an exam. A budget officer completed in minutes a job that had taken hours. A dean pulled a donor report that once took two weeks. These three outcomes, drawn from teaching, budget planning and fundraising, are what Jeff Rubin offered in Anthropic's case study as the way to know that Claude was working at Syracuse University, where he is Senior Vice President and Chief Digital Officer.